The owner of a small independent bookshop has a list of chores for the shop's Mastodon account: write threads about new arrivals, plan a month of community posts, run the occasional poll and see how posts performed overall. Before adding a plugin to Claude, he wants to know whether a single one spans that range.

Mastodon Posts Skills - Automations.app, a Claude marketplace plugin made by Automations.app, claims that breadth. According to its listing, its 12 Agent Skills cover organic fediverse posts, threads, instance rules, visibility, content warnings, alt text, hashtags, community calendars, polls, conversations, aggregate performance and moderation planning. An instance is an individual Mastodon server with its own rules. Checked against that list, the bookseller's threads, monthly plan, polls and overall results match the listed topics of threads, community calendars, polls and aggregate performance.